**What message threads do not expose**

A message thread (beta) is a conversation that the Claude API keeps on the server for a short time, controlled through the `thread` field of `POST /v1/messages`. The Messages API is the only place where the feature exists, and no API lists message threads, reads one or deletes one. The name overlaps with session threads, which live inside a Managed Agents session, but session threads are a separate feature with endpoints of their own.